**The `setMode` permission update entry in Claude Code**

`setMode` is a permission update entry type that a Claude Code `PermissionRequest` hook can return in `updatedPermissions` to change the permission mode. It takes `mode` and `destination`. Valid modes are `default`, `auto`, `acceptEdits`, `dontAsk`, `bypassPermissions`, `plan`, and `manual`, an alias for `default`. In Claude Desktop v5.1231.0 or later, Claude Code ignores the entry in local sessions and in SSH sessions to macOS or Linux. After the hook approves, the user selects a permission mode that Desktop lists.

```json
{ "type": "setMode", "mode": "acceptEdits", "destination": "session" }
```